Why did a request to Claude fail, and why was another one slow? How many tokens is an application spending, and which user or feature sent a given call? Developers answer these questions with OpenTelemetry tracing from the Claude API and the Anthropic SDK, which can place every request inside the application's own traces. The same records of real traffic can be turned into evals and used to follow latency.